**What sample data comes with the content moderation cookbook? Are those real advertisers?**

None of them are real. Anthropic's "Content policy enforcement with Claude" cookbook works three domains end to end. Ad creatives, in `data/ad_creatives/`, are the worked example. Marketplace product listings, in `data/product_listings/`, cover counterfeits, medical claims, off-platform payment and seller-tier rules. User comments and reviews, in `data/ugc/`, cover harassment, PII and spam. All companies and brands in the data are made up, and the creative images are generated with Pillow. For that reason the cookbook says its ground-truth labels are correct by construction.